Which credential does a Python webhook handler present when it drives a self-hosted worker for Claude Managed Agents (beta)? It presents the environment key. The webhook signing key on the same host has a different job, which is verifying incoming payloads. The handler loads the environment key with `os.environ["ANTHROPIC_ENVIRONMENT_KEY"]` and builds its async client from it:

```python
client = anthropic.AsyncAnthropic(auth_token=environment_key)
```

The parameter that carries the key into the client is `auth_token`.